**The Two Edges of the Activity Feed: Oldest and Newest Records**

The Compliance API Activity Feed has a boundary in the past and another near the present, and each one hides records for a different reason.

The far edge is set by retention and enablement. Activities are kept for 6 years, yet recording is not retroactive. It begins when the Compliance API is first enabled for an organization, and earlier activity is not backfilled. One category escapes this rule. An organization enrolled in Access Transparency has its Access Transparency events recorded even while the Compliance API is off, so a query reaching back before enablement may return some of those events while other activity from that period is absent.

The near edge is set by indexing. An activity becomes queryable within 1 minute of occurring, which is the documented lag and not a loose guideline. A client that polls time windows therefore places the upper bound, `created_at.lt`, at least 1 minute before the current time. Placing it closer causes a silent and permanent loss of late-indexed activities. Security posture activities can need more than 1 minute.

The loss is permanent because the lower bound, `created_at.gte`, keeps advancing. An activity indexed after its window closed carries a timestamp that later windows no longer cover, and this holds even when windows meet perfectly. Two remedies are available: extend each new window backward so that it overlaps the previous one by a few minutes, or periodically re-query an older window as a reconciliation pass. Both return some activities again, so the client deduplicates on the activity `id`.